Before posting the month's crypto activity, a financial controller wants to check which accounts the entries are assigned to and whether the costs behind each sale look right. A plain list of transactions does not show either. The TRES Finance Realized Gains & Losses report (API type `EXTENDED_RAW_TRANSACTIONS`) does, because it contains everything in the basic Transaction Ledger export plus Cost Basis ($), Realized Gain ($), COGS ($), Running Balance (T), Running Balance ($), Inventory Method and ERP Account columns.

For the ERP (enterprise resource planning system) pre-check, the controller reviews the account columns. For a cost basis audit, she verifies COGS, the cost of goods sold, per method. The TRES Finance Report Catalog also lists tax filing, capital gains reconciliation and lot-level analysis as uses of this report.